In a music notation app, Claude composes exercises by calling a tool whose input is a long list of notes. The developer wants the staff to fill in bar by bar, but the notes show up late.

Fine-grained tool streaming fits. It is a form of message streaming in the Messages API, where a response arrives incrementally as server-sent events. A tool's input is streamed to the client as Claude writes it, and the server does not first buffer and check the JSON, so the app is drawing from unchecked input.

One exception affects the display. A strict tool is one whose inputs must follow its JSON Schema. On models later than Claude 5.5, a strict tool's input can arrive in larger parts or all at once, so the renderer should cope with a whole score landing together.